Sometimes a support team can state the rule that puts a ticket in a class more readily than it can supply examples of that class. Traditional machine learning, which often rests on simple pattern matching or bag-of-words models, is the weaker fit here. Claude excels at applying underlying rules when conditions, rather than examples, define the classes, making it the better choice for such ticket classification.